The folder access question in Claude Desktop appears when a user sends a message with a folder. Release v20.24353.0, dated 2027-01-05, changed what the Enter key did at that question: on Windows and macOS, pressing Enter allowed the folder. Before this release, Enter on Windows canceled, and the message wasn't sent.